**Keeping a computer use agent working on the Claude API with 5.2 models**

A computer use agent that calls Claude Fable 5.2 or Claude Mythos 5.2 anywhere other than Amazon Bedrock needs two changes: a new `tools` declaration and an updated agent loop. Without them, its `computer_20251124` entry draws a 400 error; only Bedrock continues to accept that earlier tool. The new entry is sent without the beta header and has no `name` or display dimensions. It declares the toolset `computer_toolset_20260801`.